**Reference Sheet: Tool Names in the Darwinbox MCP Server Listing**

The Claude marketplace listing for Darwinbox, an HR platform, names tools that its MCP server offers to Claude. An MCP server is the connection through which Claude reaches the platform, and a tool is a named action on it. All the names below carry the `darwinbox_` prefix and are arranged by subject.

**Leave, attendance and shifts**

```
darwinbox_apply_assign_shift_weeklyoff
darwinbox_apply_leave_encashment
darwinbox_apply_optional_holiday
darwinbox_apply_outduty
darwinbox_apply_shift_change
darwinbox_apply_shift_change_regularize
darwinbox_apply_shift_swap
darwinbox_apply_short_leave
darwinbox_apply_weeklyoff_change
darwinbox_apply_work_from_home
```

**Recruitment and onboarding**

```
darwinbox_activate_employee
darwinbox_add_candidate_form
darwinbox_add_candidate_tags
darwinbox_are_shortlist_screen_enabled
darwinbox_assign_buddy
darwinbox_assign_manager
darwinbox_assign_onboarding_spoc
darwinbox_assign_recruiter
darwinbox_assign_verification
darwinbox_blacklist_candidates
```

**Expenses, goals and employee search**

```
darwinbox_add_expense_report_comment
darwinbox_add_unlinked_expenses_to_report
darwinbox_add_edit_goals
darwinbox_active_employee_search
```

In the first group, each of the ten names begins with `darwinbox_apply_`. The second group also has ten names, and five of them begin with `darwinbox_assign_`, covering a buddy, a manager, an onboarding SPOC, a recruiter and verification. The third group holds two tools for expenses, one for goals and one for employee search.

A name appearing in the listing does not guarantee that a given person has that tool. The listing makes availability conditional on two things that the user's organization controls: the modules it has enabled and the tool visibility configuration it has enabled for that user. The tools that someone finds in Claude follow from those settings, so a person who cannot find the expense tools or the shift tools has two places to ask the organization about.